The class argument of `outputConfig()` in the Claude Java SDK should be declared in one of two ways: as a top-level class, or as a nested class marked `static`. That class defines the schema for structured outputs, which make Claude reply with JSON of the shape you describe. A nested declaration for extracting sales contacts looks like this:

```java
static class ContactInfo {
    public String name;
    public String email;
    public String plan_interest;
    public boolean demo_requested;
}
```

You then pass `ContactInfo.class` to `outputConfig()` on `MessageCreateParams.builder()`.